**The Grants page and the "Grant role" label in Claude Enterprise**

Organization settings > Grants and Organization settings > Roles together let a Claude Enterprise organization confirm that members have access to a grant, meaning a program issued by Anthropic. On the Grants page, the section for the grant lists its requirements. These depend on the grant, and examples include data retention or a member cap. On the Roles page, the role shows "Grant role."